There is no testing budget this month for a board-game rules helper, yet its maintainer needs evidence about slow answers. The app already records when each Claude API call starts and finishes, and it saves the `usage` object from every response.

Those records are a latency profile waiting to be read, and reading them is unbilled because no new requests are sent. An application's own timing logs consist of per-call timestamps and `usage` objects. The step that makes them useful is rolling them up per task.

Here a task is one player's question, answered from start to finish. If a question about a disputed rule triggers three calls, the maintainer groups those three log entries together. The token counts in the logs also serve later, when estimating what a billed timing run would cost.